After finishing setup, an employment lawyer wants to open the file that holds her answers and check what was recorded about her practice.

The cold-start interview of the legal-builder-hub plugin, part of Anthropic's anthropics/claude-for-legal repository, tells Claude to write its configuration here:

```
~/.claude/plugins/config/claude-for-legal/legal-builder-hub/CLAUDE.md
```

If the parent directories are missing, Claude creates them. In the file she will find a `## Who's using this` section, an `## Available integrations` section, her practice profile, and the list of installed skills. The layout follows a template: Claude uses `${CLAUDE_PLUGIN_ROOT}/CLAUDE.md` as the section scaffold and writes the completed practice profile to the config path. According to the plugin's README, configuration kept at that path survives plugin updates.